A training coordinator at a manufacturer has recorded onboarding videos that show one particular Claude model in the picker. His admin chose that model as the company's starting point, and he assumes it will stay put for good.

It may change. When a Claude Enterprise organization sets its default with "Choose a specific model," the default may move to a newer version of that model once one is released. The move comes with notice: the Models page, at Organization settings > Models, shows the date ahead of time. The organization can also opt out of that update. The coordinator can ask an Owner, a Primary Owner or a member with the Identity & Access permission to watch that page, then either opt out or tell him the date so that he can re-record.